Kenji wants only the #release channel to trigger deployments through Claude, so he wrote a rule that admits exactly that channel's identifier. Then his logs show accepted requests that started in other channels.

The explanation lies in how Claude Tag's Federated agent access treats shared channels. Claude's identity token has a subject (`sub`) naming one agent, and an agent normally belongs to one Slack channel. After a public channel is shared inside an Enterprise Grid, other sessions can use its agent ID, such as sessions in other public channels shared the same way. A rule pinned to that agent's subject accepts tokens from all of them.

Because #release is public and shared across workspaces in his Enterprise Grid, its subject doesn't single out that channel. Kenji should grant that subject only access that suits every session able to use it.